"Wiring receipts" names the proof that a Claude eval arm, meaning one tested configuration, was measured properly. On the cost side, two things are required. Usage fields have to be confirmed present for each individual case, and the eval has to run on a surface that reports those fields in the first place. A cost result that arrives without these receipts does not count as evidence in a cost-reduction search.